Four tool names should appear in a client that has properly discovered what the Zoom MCP server offers: `search_meetings`, `get_meeting_assets`, `recordings_list` and `get_recording_resource`. Some clients also allow raw inspection of the protocol, and in those a `tools/list` call should succeed as well. Both tests belong to the tool discovery step of the zoom-mcp runbook, the preflight checklist in the partner-built Zoom plugin from Anthropic's knowledge-work-plugins repository.